Preparing a panel on AI in the office, a conference moderator needs a short statement of why Notion puts AI into its workspace, from someone responsible for that work. Simon Last fits: he is the Notion co-founder leading the company's AI efforts. In Anthropic's Claude Managed Agents case study on Notion, Last said: "We want to automate busy work out of knowledge work and free up humans so they can do more high-value activities." The statement has two halves the moderator can build questions on. One is what Notion wants removed, the busy work inside knowledge work. The other is what Notion wants in return, people's time for higher-value activities. It expresses an aim, in Last's own words, and the moderator should attribute it to him as a goal of Notion's.